**When command-development recommends multi-component workflows**

Multi-component workflows are Claude Code slash commands that combine a plugin's agents, skills and scripts. The command-development skill of the plugin-dev plugin lists four situations under "When to use": complex multi-step workflows, work that leverages multiple plugin capabilities, tasks that require specialized analysis, and tasks that need structured outputs. Its sample review command illustrates the idea by chaining a lint script, a code-reviewer agent, a coding-standards skill and a report template.